**The two Claude Science plugin sets**

Claude Science in Claude divides its plugins between two sets. **Claude Science: Research and analysis** holds the plugin named **Claude Science**. **Claude Science: Life sciences** holds all the others: Biomedical literature, Gene and protein lookup, Protein structure, Protein design, Small molecules, Human genetics, Cancer genomics, Gene regulation, Single cell, Pathways, Omics datasets, and Drug research. A plugin here is a package that can bring skills and connectors to Claude.